# Progressive disclosure and measuring the prefix

Two different levers lower the input cost of an agent built on the Claude API. Prompt caching makes tokens cheap when they repeat. Progressive disclosure asks an earlier question, which is whether those tokens need to be sent at all. Under this input token management strategy the model receives only essential context upfront, and the rest stays within reach in case it turns out to matter. It resembles briefing a colleague with enough information for the decision at hand and no more.

Consider a claims agent that starts with everything loaded: a full underwriting manual inside the system prompt, a prose restatement of its tools, and twelve tool schemas. To trim such a prefix you first need its size. Anthropic's Python SDK provides `count_tokens`, which takes the parts of a request and returns the total as `.input_tokens`:

```python
bloated = client.messages.count_tokens(
    model=MODEL,
    system=SYSTEM_PROMPT + tool_recap,
    tools=TOOLS,
    messages=[{"role": "user", "content": f"Claim {claim['id']}: {claim['summary']}"}],
)
print(bloated.input_tokens)
```

Here `tool_recap` is the restated tool list. In the Claude Cookbook's cost optimization guide, published August 9, 2026, this request measured 13,462 tokens. Repeating the call after each edit to the prompt or tool definitions shows how the bloat changes.

Token counts describe what is sent, and a second measurement describes how much of it is served from cache. Edits made while optimizing can introduce a cache-breaking change, so the cache hit rate should be tracked both during the work and afterward. The Claude Console displays the cache read/write token split. Alternatively, record `usage.cache_read_input_tokens` and `usage.cache_creation_input_tokens` from every API response and follow the ratio between them.